To work with live transcription in the Zoom Video SDK on Linux, an application calls `getLiveTranscriptionHelper()` and receives an `IZoomVideoSDKLiveTranscriptionHelper*`. Audio works the same way: `getAudioHelper()` yields an `IZoomVideoSDKAudioHelper*`. The Zoom plugin's Linux architecture guide also shows `getVideoHelper()`, `getShareHelper()`, `getChatHelper()`, `getRecordingHelper()` and `getLiveStreamHelper()`. All seven of these feature getters are called on the SDK's main singleton, the `IZoomVideoSDK` object.

```cpp
IZoomVideoSDK* video_sdk_obj = CreateZoomVideoSDKObj();
IZoomVideoSDKAudioHelper* audio = video_sdk_obj->getAudioHelper();
IZoomVideoSDKLiveTranscriptionHelper* transcription = video_sdk_obj->getLiveTranscriptionHelper();
```